**Isn't a project just a folder of chats?**

*I've always treated claude.ai projects as groups of chats. Now I hear there's a newer kind. Does the Compliance API need a separate endpoint for it?*

Your picture fits a classic project, which bundles chats. The new projects experience works differently: the project is a single ongoing conversation in which Claude coordinates related work and starts a thread for each task.

No separate project endpoint is needed. For Claude Enterprise organizations, the Compliance API's project endpoints return classic and new-style projects together in one list, and both kinds have the same fields. When your code needs to know which kind it is handling, the `is_coordinated` field is `true` for the new experience and `false` for classic.